**Q: I keep seeing `FederationRule` while reading about workload identity federation in the Claude API. What is it, in plain terms?**

A `FederationRule` is an authorization rule that binds an external OIDC (OpenID Connect) identity to Anthropic. It evaluates its match conditions and then mints an OAuth access token for the resolved target. In the rule's JSON, those two parts appear as the `match` and `target` objects, and a target can be a service account.

The minted token is scoped to a single workspace where the rule is enabled. To inspect a rule, call `GET /v1/organizations/federation_rules/{federation_rule_id}` with an OAuth access token that has the `org:admin` scope; Admin API keys are not accepted there.